Each time a developer on a hiking-trail guide wants to try a question on his agent, he launches the whole mobile backend locally. All he needs is to ask once and read the answer.

With an agent and an environment already in place, a Claude Managed Agents session can be run from the shell using three `ant` CLI commands:

```bash
# 1. Start the session
ant beta:sessions create --agent "$AGENT_ID" \
  --environment-id "$ENV_ID" --title "Trail question"

# 2. Post a user message
ant beta:sessions:events send --session-id "$SESSION_ID" \
  --event '{type: user.message, content: [{type: text, text: "What should I pack for a day hike?"}]}'

# 3. Read the conversation
ant beta:sessions:events list --session-id "$SESSION_ID" \
  --type user.message --type agent.message --format auto
```

`SESSION_ID` is the `id` from the output of the first command. The third step belongs after the agent has replied, and `--format auto` keeps the default interactive explorer from opening in the terminal.